**Q: Blog, LinkedIn, X, marketing email: what tone does Anthropic's brand-review skill suggest for each?**

The tone-by-channel guide in the Marketing plugin's brand-review skill pairs each channel with a tone and a sample line.

- Blog posts should be informative, conversational and educational: "Let's walk through how this works and why it matters for your team."
- LinkedIn calls for professional, thought-provoking and concise writing: "Three things we learned from running 50 campaigns this quarter."
- Twitter/X should be punchy, direct and sometimes witty: "Your landing page has 3 seconds. Make them count."
- Email marketing should be personal, helpful and action-oriented: "We put together something we think you'll find useful."